How can Claude tell whether a grid of numbers on a pitch deck slide is a real table? If the columns were made by typing `|` or by spacing things out with tabs or spaces, it is only text. That test comes paired with a required follow-up: after building any table, confirm it is a genuine PowerPoint table object, using the methods described in `xml-reference.md`. Both the test and the verification step belong to the pitch-deck skill in the Pitch Agent plugin of Anthropic's financial-services repository on GitHub.